A video-editing service has Claude trigger renders that take a long time. The developer wants to acknowledge the call at once and deliver the finished render later, without freezing the conversation.

Async tools on the Claude API fit: a slow tool call is answered right away with `status: "running"`, and the actual result follows afterwards. The SDK tool runner, the beta helper that normally automates the tool loop, doesn't support async tools, so the developer has to write a manual loop.

That loop needs a different exit rule. An ordinary manual loop finishes once `stop_reason` is `end_turn`. With async tools, a response can end that way while a render is still in progress, and exiting then would leave the result unsent. The loop therefore doesn't stop at `end_turn` while any call is running. It stays alive so that it can send that call's result.